# Timeline: one filter change in a build-dashboard dashboard

Dashboards made with the `build-dashboard` skill (from the data plugin in Anthropic's GitHub repository `anthropics/knowledge-work-plugins`) react to a filter change in a fixed sequence. Here a viewer has picked a region and left the category dropdown on its "All" entry.

**Step 1: the filters are read.** The `applyFilters()` method collects every filter, which in the skill's template means region, category, start date and end date. The two dropdowns are read through this helper:

```javascript
function getFilterValue(selectId) {
    const val = document.getElementById(selectId).value;
    return val === 'all' ? null : val;
}
```

Region yields the chosen value. Category yields `null`, since its value is `'all'`, and so it places no restriction on the rows.

**Step 2: the rows are rebuilt.** `this.filteredData` is recomputed by filtering `this.rawData`. A row that fails any active filter is excluded, through checks such as `if (region && row.region !== region) return false;`.

**Step 3: the dashboard refreshes.** Three calls follow in order: `this.renderKPIs()` for the headline number cards, `this.updateCharts()` and `this.renderTable()`.

**Step 4: chart data is swapped.** For changing an existing Chart.js chart after a filter change, the skill provides `updateChart(chart, newLabels, newData)`. It sets `chart.data.labels` and then inspects the shape of the new data. When `Array.isArray(newData[0])` is true, `newData` holds multiple datasets, and each is assigned to `chart.data.datasets[i].data`. In any other case `newData` is assigned to `chart.data.datasets[0].data`.

**Step 5: the chart is redrawn.** The last line of `updateChart` is `chart.update('none')`. Passing `'none'` turns off the Chart.js animation, so the new figures appear instantly.